**Making Claude's activity identifiable in Linear's audit log**

To see Claude's work under its own entry in Linear's audit log, give Claude a Linear seat of its own before connecting Linear to Claude Tag. The tickets Claude files and the updates it posts then show under that seat. In practice, this means generating the connector's credential, a Linear personal API key, from the dedicated seat for Claude and avoiding a key made from your own Linear account.